To find out when a new API key was created, or when the Claude Desktop configuration or permission policies were saved, an organization running Claude Desktop on a third-party provider (3P) from the Enterprise Admin Console uses the Compliance API's Activity Feed. The file from the "Export logs" button omits changes like these. Recording in the Activity Feed begins at the moment the Primary Owner turns on the Compliance API switch, so coverage of these administrator changes starts from that point.